A JWT presented under the jwt-bearer grant names its issuer in the `iss` claim, and for an Anthropic federation issuer that claim has to equal the registered value exactly. In the Anthropic Terraform provider, the `anthropic_federation_issuer` data source reports that registered value as `issuer_url`. Separately, the admin-chosen slug that identifies the issuer appears in the `name` attribute.

```hcl
output "issuer_identity" {
  value = {
    name       = data.anthropic_federation_issuer.idp.name
    issuer_url = data.anthropic_federation_issuer.idp.issuer_url
  }
}
```